**I'm new to the Finance plugin in Claude Cowork. I assumed /close-management was the one that produces the balance sheet and P&L at close. Is that right?**

That job belongs to a different skill. In the Claude Cowork Finance plugin, `/financial-statements` generates the statements: the income statement, the balance sheet and the cash flow statement, with period-over-period comparison and variance analysis.

`/close-management` handles the process instead. It manages the month-end close with task sequencing, dependencies and status tracking. Use `/financial-statements` when you need the statements themselves, and `/close-management` when you need to track the order of close tasks, what each depends on and where each stands.